**Q: Our org turned off the Sonnet version that one of my scheduled tasks uses in Claude Code on the web. I believe the task gets switched to Opus in that situation. Is that still how it works?**

That was the earlier behavior. With the Claude Code 2.1.352 release, Claude Code on the web changed how it handles scheduled tasks whose model an organization has turned off. A Sonnet task, for example, now usually runs on the newest allowed Sonnet instead of switching to Opus.

Note the word "usually": moving to the newest Sonnet that your organization allows is the typical outcome for a Sonnet task, and it isn't promised for every case.